**Q: I've written React for years, and "verifiable component architecture" is new to me. What does the How We Claude Code workshop mean by it?**

In phase 3 of How We Claude Code, a workshop in Anthropic's anthropics/cwc-workshops repository, the term describes an architecture where every unit declares three things: fixtures, invariants, and a machine-readable DOM contract. An agent, or a CI system, can observe that contract at runtime and so verify the components of the running app. The workshop demonstrates the idea with a Vite + React todo app in the `phase-3-verify/` folder. The full design write-up is in `phase-3-verify/README.md`, and `phase-3-verify/docs/verification.html` gives an in-depth tour of how the verification system works.